# Effort and instructions: which lever moves Claude Fable 5.2

Effort is the API setting that controls how deeply Claude Fable 5.2 thinks. Its levels are `low`, `medium`, `high`, `xhigh`, and `max`, and the default is `high`. Some behavior responds to this setting, and some responds to the wording of the prompt.

Thinking responds to effort. Claude Fable 5.1 usually obeys a line like "answer directly without deliberating." In Anthropic's testing, that kind of line did not stop Claude Fable 5.2 from thinking at `medium` effort and above. From `high` upward, Claude Fable 5.2 thinks ahead of almost every reply. When simple requests are too slow or too expensive, lower the effort level for those turns.

Lowering effort has a side effect on long work. During long, multistep tasks, Claude Fable 5.2 sometimes closes a turn early: it lists the remaining steps, offers to continue, or halts at an ordinary obstacle. Early endings are more frequent at `low` and `medium` effort. Consider a support tool that answers quick product questions and also runs a long log investigation. The quick questions are the turns that suit a lower level, while the investigation is the kind of task where that level makes unfinished turns more likely.

Writing style responds to the prompt, and strongly. Claude Fable 5.2 follows style rules closely. A rule carried over from an older prompt, such as "never write a sentence longer than ten words," is a hard limit on sentence length, and it can leave the prose choppy. If replies read that way after a move to Claude Fable 5.2, review the prompt's style rules.